"Missing events" is an entry in the common-errors table of the Zoom plugin's guide "Meeting Details with Event Subscription", a partner-built file in the anthropics/knowledge-work-plugins repository. It describes Zoom meeting webhook events that do not arrive. The cause given is a subscription that is not active, and the solution given is to check Event Subscriptions in the Zoom Marketplace.